An invoice-scanning service for small restaurants changes its model from Claude Haiku 4.5 to Claude Haiku 5.5, and every call fails with a 400 error. The old code caps the model's reasoning at a fixed token count, writes the first character of the model's reply itself to force a format, and tunes the randomness of the output.

Each of those three habits is rejected by Claude Haiku 5.5:

- `budget_tokens`, the manual thinking budget, returns a 400.
- Assistant prefill, where the request supplies the start of the assistant's reply, returns a 400.
- Non-default sampling parameters return a 400. On API version `2026-10-21`, any value is rejected, default or not.

The fix is to strip all three from the request. Removing the sampling parameters entirely avoids the error, including on `2026-10-21`. Thinking on Claude Haiku 5.5 is adaptive and on by default, so no budget is needed.